Chaser, according to its listing in the Claude marketplace, lets a team create, assign and track tasks right inside Slack conversations. The listing presents this as an alternative to switching to a separate tool. It also claims that adopting the Slack-native app involves "no new app to learn and no training required", since the work happens where the team already communicates.